**Should my loop build, detect or strip any API-generated text when I turn on async tools? I'm picky about my system prompt.**

There's nothing to build or parse. When `tools` includes the wait tool (`"type": "wait_20261101"`), which lets Claude wait for a slow call's result, the Claude API might add a short paragraph to the system prompt. It also adds short text to running results (`status: "running"`) and to late results, the ones that you send afterward for the same call. Your application writes none of this text and parses none of it.

The two additions are counted differently. The system prompt paragraph takes up some of the context window but isn't counted as input tokens. The text on running and late results does count toward input tokens.